Nested subagents in Claude Code are subagents started by another subagent. A subagent is a specialized AI assistant that handles a delegated task in its own context window, and by default it can spawn subagents of its own, up to three layers below the main conversation. Nesting fits a delegated task that breaks into parallel subtasks. One example is a reviewer subagent that produces a set of findings and dispatches a separate verifier subagent for each of them.